**For Sign in with Claude, I normalize emails with Python's `.lower()`, strip dots, and drop `+tags` before matching accounts. Fine?**

All three steps break the comparison rule for Sign in with Claude, which is in beta. Lowercase only the letters A to Z, in both the ID token's `email` claim and the stored address, because a built-in case function might alter other letters too. Keep dots and everything after a `+`, and require the full addresses to be identical:

```python
AZ = str.maketrans("ABCDEFGHIJKLMNOPQRSTUVWXYZ", "abcdefghijklmnopqrstuvwxyz")

def same_address(claim: str, stored: str) -> bool:
    return claim.translate(AZ) == stored.translate(AZ)
```

A `False` result means that the account doesn't hold your user's address, so don't modify it.